**What is Fast Mode on Claude Opus 5.5 actually for? I'm trying to work out whether my project would benefit.**

Fast Mode prioritizes speed. According to Anthropic, it offers up to 2.5x faster output token generation on Claude Opus 5.5; that figure is an upper bound and refers to output tokens. Anthropic names three uses: rapid iteration, live debugging, and interactive agents where output speed results in a better user experience. As of the October 22, 2026 announcement, Fast Mode on Claude Opus 5.5 was generally available to customers of Claude Models on Google Cloud (Anthropic managed), at $8 per million input tokens and $40 per million output tokens.